`dangerouslyAllowBrowser` is the SDK option that enables use of the Claude API SDK in web browsers. It is set to `true` at the point where the SDK is instantiated:

```
dangerouslyAllowBrowser: true
```

Browser support dates from August 22, 2024, when the Claude API began returning CORS (cross-origin resource sharing) headers in its responses.